Detectability, in `/claude-api hillclimb`, is an eval's ability to show the improvement that a developer wants from a Claude-powered app. It rests on three numbers from the baseline. The noise floor is the paired-difference confidence-interval half-width on the target metric. The headroom is the ceiling minus the baseline. The third number is the smallest improvement the developer would act on. When the noise floor exceeds the headroom or that smallest improvement, the loop cannot demonstrate a real in-scope win, whatever the quality of the changes.